**Exceptions written into the word-limit prompt**

Anthropic's word-limit prompt is system prompt text for strict limits that has Claude Opus 5.6 aim for about 70% of a maximum word or character count. Its remaining sentences qualify that target:

```text
When you edit the user's own text or write a piece for a form or application, stay just under the limit instead. A limit given with one request covers only that reply, and one set for the whole conversation holds for later replies until the user asks for something longer. Go over a limit rather than leave out safety information.
```

Two exceptions result: edits and form or application pieces land just under the limit, and safety information outranks it. The middle sentence sets how long a limit lasts.